Anthropic's claude-quickstarts repository includes an example browser driver, found under `browser-toolset`, for the beta browser toolset in the Python and TypeScript SDKs. A driver is the component that operates the browser for Claude. This one comes in both languages and controls Chromium through the Chrome DevTools Protocol, abbreviated CDP. It is an example only and isn't production code.